**Can one repo come back in both `repositories` and `read_only_repositories`?**

No. Get Bundle Repositories in the Claude Tag API (beta, Claude Enterprise organizations only) puts a repository with write access in the write access list alone.

That rule can hide a second grant. A person can give a repository both write and read-only access in claude.ai, and the read-only grant stays out of sight until you remove the repository from the write access list. It then shows up in the read-only list.

To revoke both kinds, send both lists to Update Bundle Repositories without that repository. This body drops `acme/api` while keeping one entry in each list:

```json
{
  "repositories": ["acme/web"],
  "read_only_repositories": ["acme/docs"]
}
```